Custom auto mode rules in Claude Code are written in prose, so an entry can turn out ambiguous, repeat another one, or be likely to produce false positives from the classifier. Claude Code can review your own `allow`, `soft_deny`, `hard_deny` and `environment` entries with AI and point out these problems. Once you have written custom rules, request that review with this subcommand:

```bash
claude auto-mode critique
```